A radio producer, Jun, relies on an agent to assemble a morning briefing. He notices that it begins slightly later than the time listed for it and asks the station's engineer whether something is lagging.

The small gap is expected. According to the documentation for the Anthropic Terraform provider's `anthropic_beta_deployments` data source, each scheduled fire of a Claude Managed Agents deployment's cron schedule is offset by a small per-schedule jitter. A run actually starts at or shortly after the time listed in `upcoming_runs_at`, the list of up to 5 upcoming cron occurrences under `items.schedule.cron`.

The engineer treats each listed timestamp as the earliest start and not as an exact one. To see when the most recent scheduled run actually began, she reads `last_run_at` in the same `cron` block, and she leaves some margin between the schedule and Jun's deadline.